An investor-relations manager's branded file still holds old sample slides, and she worries they will turn up in every new deck. The SKILL.md template that ppt-template-creator (from Anthropic's anthropics/financial-services repository) fills in handles this: it tells Claude to load `assets/template.pptx` with python-pptx, delete all existing slides first, and only then add fresh slides from layouts.

```python
from pptx import Presentation

prs = Presentation("path/to/skill/assets/template.pptx")

# DELETE all existing slides first
while len(prs.slides) > 0:
    rId = prs.slides._sldIdLst[0].rId
    prs.part.drop_rel(rId)
    del prs.slides._sldIdLst[0]

# Add slides from layouts
slide = prs.slides.add_slide(prs.slide_layouts[LAYOUT_IDX])
```

The loop repeatedly drops the first slide's relationship and removes its entry until none remain. `LAYOUT_IDX` is the index of the chosen layout.